**What name does a bundled skill end up with in Claude Code?**

Each skill in a skill-bundle plugin is registered in Claude Code as `<plugin-name>:<skill-name>`, meaning the plugin's name, a colon, and then the skill's name. A skill-bundle plugin is one whose marketplace entry lists its skills directly, using `"strict": false` and an explicit `skills` array, for a source repository that ships `SKILL.md` files without a `.claude-plugin/plugin.json` manifest. The template entry in the anthropics/claude-plugins-official README has `"name": "example-bundle"`, so the skills it declares would each be registered with `example-bundle:` in front of the skill's name.